Writing the first words of Claude's answer at the end of a request, known as a prefill, has a side effect when a thinking budget is set: the Claude API serves that request with thinking off and reports nothing. A tool loop that strips the thinking block before returning the assistant turn gets the same silent result. These are the two situations that disable extended thinking, the deprecated `budget_tokens` setting for earlier models such as `claude-haiku-4-5-20251001`. Each leaves an in-progress assistant turn that lacks an opening thinking block, and the only symptom is a response without one.